Priya leads engineering at a travel booking company. Her team's assistant hands each request to one of several helper agents, and she wants something her architects can read before they decide whether to keep building that way.

Anthropic published an article on this question on October 22, 2026: "Building agents: When to fold subagents into your main agent loop," written by Diane Sarkis for Claude Platform. A subagent is an agent with its own context window, tools, and instructions, run by a coordinator. The article argues that using fewer subagents, in favor of progressively disclosed context and tools, can improve quality while reducing cost and latency. Progressive disclosure means that the agent sees short descriptions of its skills and tools and loads them fully only when needed. The article covers when and how to migrate, and its listed reading time is 18 minutes.